A communications volunteer at an animal shelter has a long to-do list: opening lines for adoption posts, captions for short clips of the dogs, a way to reuse last month's newsletter, and permission questions about photos that adopters send in. He wonders whether one tool could handle all of it.

The Social Posts Skills - Automations.app plugin is a candidate. Its Claude marketplace listing says its skills cover organic social post briefs, hooks, copy variants, carousel storyboards, short-video captions, threads, repurposing, calendars, accessibility, community drafts, UGC rights, analytics, experiments, link and CTA review, and editorial approval. UGC means user-generated content, such as those adopter photos, and CTA means call to action. His opening lines fall under hooks, the clips under short-video captions, the newsletter under repurposing, and the photo permissions under UGC rights.